Roughly 2,000 new agents a day and 450,000 daily tool calls, which Anthropic's case study also calls agent actions, describe the usage of one Claude-based automation product five months after its launch. Thousands of customer agents shared that volume, handling work from email triage to revenue reconciliation. The product was Tasklet, from the productivity startup of the same name.